**Q: Our security team wants to control which MCP servers staff can connect to, from one place. Does the Model Context Protocol have anything for that?**

Yes. The Model Context Protocol (MCP) has an extension called Enterprise-Managed Authorization, identified as `io.modelcontextprotocol/enterprise-managed-authorization`. It lets an organization govern access to MCP servers centrally, using the identity provider (IdP) that the organization already runs. An IdP is the system that employees sign in to with their corporate identity.

The practical change is in who manages access. Without the extension, every employee authorizes every MCP server one at a time. With it, your IT or security team maintains the access policies in a single place, and employees no longer grant access server by server.